**Claude Tag usage page says $0.00. Broken?**

*Busy pilot, lots of threads in Slack, every channel at zero.*

Check whether a promotional credit is covering your pilot. The Claude Tag usage page at `claude.ai/admin-settings/usage/claude-tag` breaks spend down by channel, but it leaves out usage that a promotional credit pays for. Covered usage appears there as $0.00, even when Claude has been doing plenty of channel work.

That makes the breakdown unhelpful for sizing a spend limit during a credited pilot. Use `claude.ai/analytics/claude-tag` instead, where the **List price** column of the **Spend by channel** table shows each channel's list-price spend for the current month with the covered usage included.